# Troubleshooting MCP content blocks (schema 2026-07-28)

These entries apply to servers and clients that use version 2026-07-28 of the Model Context Protocol (MCP) schema.

**An audio block does not match the schema.** Compare it with the definition of `AudioContent`, the block for audio provided to or from an LLM. This one is incomplete:

```json
{ "type": "audio", "data": "<base64>" }
```

Three fields are required: `type: "audio"`, `data` with base64-encoded audio, and `mimeType`. Only `annotations` and `_meta` can be left out. The complete block is:

```json
{ "type": "audio", "data": "<base64>", "mimeType": "audio/wav" }
```

**A media block works with one provider and not with another.** `mimeType` is mandatory on `ImageContent` as well as on `AudioContent`, so first confirm that it is set. If it is, consider the format itself, because providers may differ in the image types and audio types that they support.

**A link returned by a tool is missing from `resources/list`.** This is permitted. A `ResourceLink` (`type: "resource_link"`) names a resource that the server is capable of reading and is included in a prompt or tool call result. Nothing guarantees that links returned by tools also show up in `resources/list` results, so the absence does not indicate a faulty server.

**A link's icon does not appear.** Check the icon's MIME type. The optional `icons` field of a `ResourceLink` lists sized icons that a client can display. For clients that support rendering icons, `image/png` and `image/jpeg` (and `image/jpg`) are MUST-level. `image/svg+xml`, which needs security precautions, and `image/webp` are only SHOULD-level, so a conforming client may lack them.